**Q: I'm new to this. Searching for competing drugs could go on forever, so when is the asset-comps competitor search supposed to stop?**

It stops at saturation or at a budget limit. The enumeration phase of asset-comps, a skill in Anthropic's anthropics/life-sciences repository, tells Claude to "Search until saturation, within the budget in SKILL.md." Saturation is the point where additional searches stop yielding new competitors: as long as new names turn up, the search continues, and once results contain only drugs already listed, it is finished.

The second exit comes when enumeration has used its share of the budget. In that case Claude is told to note in `anomaly_flags` which of the skill's search strategies were not tried.